Teams that mix AI agents with human members are what one Claude marketplace listing calls hybrid teams, and the plugin on that listing is aimed at them. That plugin is Meko. According to its own description, it is a cloud platform for data persistence, giving agents and people a place to keep shared context. The short line that introduces it in the marketplace is "Shared context for agents that work and learn together."